The marketing plugin in anthropics/knowledge-work-plugins, Anthropic's GitHub repository, defines eight connector categories. Each has a placeholder that stands for whatever tool the user connects in that category:

- Chat: `~~chat`
- Design: `~~design`
- Marketing automation: `~~marketing automation`
- Product analytics: `~~product analytics`
- Knowledge base: `~~knowledge base`
- SEO: `~~SEO`
- Email marketing: `~~email marketing`
- Marketing analytics: `~~marketing analytics`

Every placeholder begins with two tildes, and `~~SEO` is written in capitals.